Interview practice sessions in a job-coaching app run for many turns, and the Ruby backend resends the growing conversation each time. The developer wants the repeated part reused, but would rather not decide by hand which block gets flagged on every call.

For prompt caching on the Claude API, the Anthropic Ruby SDK takes `cache_control:` as a top-level parameter of `messages.create`, alongside `model:` and `messages:`. Set there, it places the cache marker on the last cacheable block automatically, so the application does not have to find that block itself.

```ruby
message = client.messages.create(
  model: :"claude-opus-5-6",
  max_tokens: 16000,
  cache_control: { type: "ephemeral" },
  messages: history
)
```

In this example `history` is the array of `{ role:, content: }` hashes collected so far. The response fields `message.usage.cache_creation_input_tokens` and `message.usage.cache_read_input_tokens` show whether the cache was hit.